**Q: Merge queue plus pr-review-crew: who answers the required check on the queue's commit?**

The queue job in `review.yml` does. GitHub's merge queue asks for required checks again on its own commit, and in the pull request review crew from anthropics/claude-quickstarts that job answers for `review-crew / people`, the check that tracks human approvals.

It passes the check only when the pull request's own people check passed, on the same head, set by the same app. In every other case it fails the check, so the queue drops the pull request with a reason. A pull request from a fork always fails, and so does one whose people check does not carry the crew's own title. In observe mode, the crew's default, the queue job sets nothing.